**My service account on Claude Platform on AWS runs inference fine against its workspace ARN, but adding `ListWorkspaces` to that same statement changed nothing. Why?**

`aws-external-anthropic:ListWorkspaces` is an account-scoped operation, meaning it applies to the account as a whole rather than to one workspace. Naming a workspace ARN as its resource has no effect. The same holds for `aws-external-anthropic:CreateWorkspace`. Both have to be granted with `Resource: "*"`. Leave your workspace-scoped inference statement as it is and add a second statement to the IAM policy:

```json
{
  "Effect": "Allow",
  "Action": "aws-external-anthropic:ListWorkspaces",
  "Resource": "*"
}
```

Include `CreateWorkspace` in that wildcard statement only if the account also needs to create workspaces.